**Making custom categories match the default ones**

So that added categories look like the built-in ones, write each as a bold descriptive header followed by bullets. The header takes the form `**Category Name:**`, and every bullet names a specific vulnerability or pattern to check for, described clearly and actionably. This is the layout expected of the file passed to the `custom-security-scan-instructions` input of the Claude Code Security Reviewer GitHub Action (anthropics/claude-code-security-review).

```
**Another Category:**
- More specific checks
- Additional patterns to identify
```